An issue in an AI agent may lie in a prompt, a model, a tool call or a downstream dependency. To pinpoint it, Datadog proposes correlating the agent's telemetry with logs, infrastructure, application performance monitoring (APM) and real user monitoring (RUM). The product that does this correlation is Datadog Agent Observability, and its Claude Marketplace listing titles the capability "Resolve issues with full-stack context".